None of the case names that a brewery's developer copied from his planning sheet line up with the scored rows for his Claude-powered label-copy writer. The sheet says `IPA / hazy #2`, but his runner cleaned that up to make a safe file path, and its row carries a different string:

```json
{"prompt_id": "IPA_hazy_2"}
```

The eval hill-climbing workflow (`/claude-api hillclimb`) stores the IDs of the data split, such as train cases for study and test cases held out, in `_state.json`. They must match the `prompt_id` values in `baseline/results.jsonl` exactly, because a runner that sanitizes ids for file paths keys its rows on the sanitized form. He therefore copies the IDs from the baseline results instead of the sheet, recording `IPA_hazy_2`, and keeps the split fixed afterwards.